The Internal use only terms, the Commercial Terms of Service, and the Service Specific Terms are examples of the agreements a company holds with Anthropic. On Claude Platform, Claude Platform on AWS, and Claude Models on Google Cloud (Anthropic managed), such agreements set the terms of availability for Enterprise Frontier Safeguards, which currently has beta status.